A Terraform provider for Claude Platform was launched in beta on December 3, 2026. It manages organization resources, such as workspaces, service accounts, Workload Identity Federation issuers, and federation rules. It also manages Claude Managed Agents resources, such as agents, environments, vaults, and skills. Installation is from the Terraform Registry, where the source address is:

```
anthropics/anthropic
```